**Q: In Claude Code I type `/plan`, and then I type my task as a second message. Can I do that in a single line?**

Yes. Claude Code 2.1.72 (March 10, 2026) added an optional description argument to `/plan`. Put the task right after the command:

```
/plan fix the auth bug
```

With a description attached, Claude Code enters plan mode and starts immediately, so the second message is unnecessary. Because work begins at once, finish writing the description before you submit it. The argument is optional, so `/plan` with nothing after it remains valid if you prefer your two-step habit.